REFINE_STEPS and MAX_COMMIT are two settings of `/math-proof:siege` in the math-proof plugin for Claude Code, with defaults of 2 and 9. Both apply to the FULL proof tail, one version of the stage after the rounds in which proof.md is written, checked and finalized. A run whose final goal was certified during the rounds gets the SHORT tail in place of the FULL one.